**Q: I heard the claude-tag-oncall handoff has a shorter weekly version organized by service. True?**

True. The `oncall-handoff` template in Anthropic's claude-tag-oncall plugin includes a compact weekly digest for a broad audience. It fits in one screen and is grouped by service, not by category. Its header counts pages, high-urgency pages, incidents and open items:

```
Oncall week <start>–<end> <tz> — <N> pages (<H> high), <I> incidents, <O> items open.
```

One line per service follows; the template's shortest example is "**search-svc** — quiet." The digest closes with carried-forward and resolved counts and a pointer to the complete handoff:

```
Carried forward: <n> items, <r> resolved this week. Full report: <link>.
```